A bicycle repair assistant on `claude-sonnet-5-5` stores histories in which a mechanic often sends two messages in a row. When the 400 error "The block is bound to a different conversation" arrives, the developer looks up the named position in the stored array and lands on the wrong message.

That error counts a `role: "system"` message, or a second consecutive message of the same role, as part of the message before it, so its position can be lower than the array index. For an exact location, send the beta header `thinking-binding-controls-2026-08-01` with adaptive thinking and `prefix_mismatch_behavior` set to `"drop_block"`, then read `input_transformations` in the Claude API response:

```json
{
  "input_transformations": [
    {
      "type": "thinking_dropped",
      "path": "messages.1.content.0",
      "reason": "prefix_binding_mismatch"
    }
  ]
}
```

An entry's `path` counts every message separately and always gives the block's place as it was sent.